Jonas, a bioinformatics engineer, writes his single-cell pipelines with Claude Code and keeps pasting notes about scvi-tools models into every new session. He wants that know-how installed once on his laptop.

The scVI-Tools skill bundle, a single skill with workflows, parameter tuning guidance and troubleshooting for scvi-tools models, does this. To install it in Claude Code, Jonas downloads the ZIP file for the scvi-tools skill. On his own computer, he unzips it into a new folder named `scvi-tools` inside `~/.claude/skills/`. The skill's SKILL.md file must end up at this exact path:

```
~/.claude/skills/scvi-tools/SKILL.md
```

Once the file is there, he starts Claude Code and runs `/skills` to check that scvi-tools is listed.